**Result of the regular tool-calling baseline**

The regular tool-calling baseline in the Claude Cookbook guide on Programmatic Tool Calling (November 24, 2025) used `claude-sonnet-4-6` on the Claude API, with tool results passing through the model's context. Working from a mock team expense API, the model analyzed approved Q3 travel expenses for eight engineers, ENG001 to ENG008. It reported three of them over the standard $5,000 quarterly travel budget: Alice Chen (ENG001) at $6,753.62, Carol White (ENG003) at $6,483.49 and Grace Taylor (ENG007) at $5,289.35.